**From laptop to production: what has to change?**

*The Python Linked billing refresher looks finished to me, but my lead says it has gaps. Where are they?*

Your lead is right about the sample for Linked billing (Claude Platform OAuth, in beta). Two functions are stubs: `load_tokens(connection_id)` must read a connection's newest tokens from your secret store, and `save_tokens(connection_id, tokens)` must write them. The write loop catches `OSError` as a stand-in, so replace it with your store's error type. Then there is the lock:

```python
connection_locks: defaultdict[str, threading.Lock] = defaultdict(threading.Lock)
```

These locks work inside one process only, so multiple replicas need a lock that they all share. The sample also leaves you two behaviors: waiting and resending after a `429` or a `503` refusal, and pausing other customers' refreshes on every replica after a lost refresh.